**The three calls in the feasibility prompt**

`prompts/00-feasibility.md`, part of Anthropic's Claude Code Migration Kit, has Claude make three calls, meaning committed judgments, about the repository being considered for a language migration:

1. Structure-preserving or redesign?
2. What does verification cost?
3. Do the tests survive?

Each call ends in one committed line that names the files that forced it. The prompt states the rule directly: "a call without file paths is no call."